# Lookalikes: Three Pairs of Designs for One-Question Agents

Document Q&A agents, tutoring solvers and support agents on Claude Managed Agents (beta) handle one question at a time. For them, some multi-model designs are discouraged while similar-looking ones are fine. Each pair below uses a history tutor as the example.

**Pair 1: auditor versus advisor.** An auditor agent that grades the tutor's finished answer is an extra pass. By default the tutor produces its own answer, with no roster of additional solvers, checkers, voters or auditors. An advisor that the tutor consults mid-turn falls outside this advice. It is a separate choice and does not count as an extra pass.

**Pair 2: copies that re-solve versus copies that read.** Three copies that each answer the question and then vote are redoing the same work. Copies that each read part of the material for one question are doing independent pieces, which is allowed. That setup uses a `{"type": "self"}` roster, `workflows: {"type": "disabled"}` and no sentence about workflow runs in the `system` prompt. Workflows stay on only when the question spans hundreds of documents. A team of helpers or specialists that the user asks for is treated as a team and keeps workflows on, even when it works on one item at a time.

**Pair 3: an unrequested check versus a requested one.** A developer who moves the check into client code, as a re-check loop, a second session or another model call, has still built a second pass. It multiplies the cost of every answer and is discouraged however much accuracy is stressed. When the user explicitly asks for a checker, build it and state what it adds to the cost of each answer.